Helen runs a small design studio and keeps a personal crypto account on the side. At the end of each month she wants a clear picture of what she holds, what is still open, what went in and out, and what she pays in charges.

The OKX-Global-ATK-Simple plugin from the Claude marketplace lets users monitor their own portfolio on the OKX exchange. The listing names five things that it covers: balances, positions, earn holdings, transaction history and fees. Earn holdings relate to OKX's earn offerings, which the listing gives as flexible savings, on-chain staking and lending.

Portfolio monitoring works via OAuth, the authorization method that links the connector to her OKX account. The connector's access is read-only. Helen begins with the "Add to Claude" link on the plugin's page.